The effort setting should be held fixed for the whole of any Claude session whose cost is being measured. On the Messages API, the top-level effort shapes the rendered prompt, and changing it mid-conversation can invalidate all or part of the prompt cache. If that happens during a measurement, the noise from cache invalidation ends up in the cost numbers of the effort arm, meaning the effort configuration under test.